Every semester, a volunteer coordinator at a food bank hands moderation of the group's chat rooms to a new set of team leads. A helper is automating the handover: see who is in charge now, raise the new leads, and step the old ones down. In Zoom Team Chat these people are channel administrators, and the Zoom plugin's `granular-scopes.md` file in Anthropic's knowledge-work-plugins repository lists an OAuth scope for each account-level step:

- List channel administrators: `team_chat:read:list_administrators:admin`
- Promote channel members to administrators: `team_chat:write:administrator:admin`
- Batch demote channel administrators: `team_chat:delete:batch_administrators:admin`

All three end in `:admin`, and none has a plain version listed. The action words also differ from the everyday verbs. Promotion is a `write` action on the singular `administrator`, while demotion is a `delete` action on `batch_administrators`, so the helper copies the names exactly.